# Five questions Ruby developers ask about caching a Claude system prompt

**Why is the keyword `system_:` rather than `system:`?**
Ruby already has a method called `Kernel#system`. The Anthropic Ruby SDK adds a trailing underscore to the system prompt argument of `client.messages.create` so that the name does not shadow that method.

**What value does `system_:` expect?**
It expects an array of text blocks. You can write them as ordinary hashes, which the SDK accepts through its `OrHash` type alias.

**Where does the cache marker go?**
Prompt caching is requested with a `cache_control` entry, and for a system prompt that entry belongs on the final block of the array. This request to Claude Opus 5.6 has one block, so that block carries it:

```ruby
message = client.messages.create(
  model: :"claude-opus-5-6",
  max_tokens: 16000,
  system_: [
    { type: "text", text: long_system_prompt, cache_control: { type: "ephemeral" } }
  ],
  messages: [{ role: "user", content: "Summarize the key points" }]
)
```

**Can the SDK call choose the position for me?**
Yes. `messages.create` also has a top-level `cache_control:` argument, written next to `model:` and `messages:`. With it, the marker is placed automatically on the last cacheable block.

**How do I get a one-hour lifetime, and how do I know caching worked?**
The lifetime (TTL, time to live) is set with a `ttl` key inside the marker: `cache_control: { type: "ephemeral", ttl: "1h" }`. For confirmation, look at the usage object that comes back with the response:

```ruby
puts message.usage.cache_creation_input_tokens
puts message.usage.cache_read_input_tokens
```

The first counter covers input tokens that went into creating the cache, and the second covers input tokens that were read from it.